A product manager at a logistics startup is putting together a timeline of agent tools for a planning meeting. She remembers that Anthropic released a hosted way to run agents, but she needs the date and the release stage before she puts it on a slide.

The product is Claude Managed Agents, which Anthropic announced on April 8, 2026. On that day it became available in public beta on the Claude Platform. Anthropic described it as a suite of composable APIs for building and deploying cloud-hosted agents at scale. Her entry can therefore read: Claude Managed Agents, Anthropic, April 8, 2026, launched in public beta on the Claude Platform.